**Q: Moving our Claude Enterprise org to role-based permissions next week. Anything to save first in case it goes badly?**

Save your member list. Before you change anything, open Organization settings > Members and export your current members as a CSV file. Should the migration to role-based permissions go wrong, that file gives you a reference to work from when restoring people's access. The timing matters: take the export ahead of any changes, so that it reflects the organization as it stood before the migration. While you're on that page, also note the built-in role that each member holds today, which is User, Admin, or Owner.